Each of twelve workers at a construction-scheduling software firm has its own throttle set to 600 calls a minute. Some read Claude organization events, others download session transcripts, and every worker holds a separate key. The developer reasons that twelve keys mean twelve allowances.

The Compliance API counts differently. Its limit is 600 requests per minute for each parent organization, shared across every key, every linked organization and every `/v1/compliance/*` endpoint. All twelve workers draw on that single budget, so the per-worker throttles should be replaced by one shared limiter, or by shares that add up to no more than 600. An even split gives 50 each.

The transcript workers need a further check. Remote session endpoints carry a second request budget on top of the shared one, while local session endpoints do not. The retry contract is documented under 429 Too Many Requests.